# Configuration, authentication and meetings in the Zoom Meeting SDK for Windows

Three parts of the Zoom Meeting SDK for Windows cover settings, identity and meeting control. The account here follows the Windows reference in the partner-built Zoom plugin, kept in Anthropic's knowledge-work-plugins repository.

General settings live in `InitParam`, declared as `struct tagInitParam`. Its `strWebDomain` field holds "https://zoom.us", and `strSupportUrl` holds a support URL; both are wide strings of type `const wchar_t*`. The language is set through `emLanguageID`, an `SDK_LANGUAGE_ID` value such as `LANGUAGE_English`. Two nested option sets are also part of the structure: `rawdataOpts`, of type `RawDataOptions`, and `obConfigOpts`, of type `ConfigurableOptions`.

Authentication belongs to the `IAuthService` interface. An application registers its auth callback with `SetEvent(IAuthServiceEvent*)` and authenticates with a JWT by calling `SDKAuth(AuthContext&)`. Those two methods and `LogOut()` return an `SDKError`. Two further methods report state instead: `GetAuthResult()` gives an `AuthResult`, and `GetAccountInfo()` gives an `IAccountInfo*`.

The meeting interface, `IMeetingService`, has a similar shape. It takes a callback through `SetEvent(IMeetingServiceEvent*)`, and it acts through `Join(JoinParam&)`, `Start(StartParam&)` and `Leave(LeaveMeetingCmd)`. All four return `SDKError`. `GetMeetingStatus()` returns a `MeetingStatus`, while `GetMeetingInfo()` returns an `IMeetingInfo*`.

Behavior on joining is shaped by five `bool` fields in the `JoinParam4WithoutLogin` structure. `isVideoOff` and `isAudioOff` start the participant with video or audio off. `isDirectShareDesktop` shares the desktop directly, `isAudioAutoConnect` connects to audio automatically, and `isAutoRecording` starts recording automatically.